Interrupting an agent's running sessions from a terminal takes one curl command against your self-hosted Claude Managed Agents server. Replace `<agent_id>` with the real ID, which has a form like `agent_local_011CYm1BLqPXpQRk5khsSXrs`, and keep the `anthropic-version` and `anthropic-beta` values as written. The call is a POST to the agent's pause endpoint, and it ends the sandboxes of the agent's sessions.

```bash
curl "$ANTHROPIC_BASE_URL/v1/agents/<agent_id>/pause" -sS --fail-with-body -X POST \
  -H "x-api-key: $ANTHROPIC_API_KEY" \
  -H "anthropic-version: 2026-10-21" \
  -H "anthropic-beta: managed-agents-2026-04-01"
```